The `"hooks"` lock in Claude Code's managed setting `strictPluginOnlyCustomization` stops frontmatter hooks in personal and project skills, custom commands, and agents from running, but it doesn't remove the items that contain them. Those skills, commands, and agents still load as long as their own surface isn't locked. With the configuration below, a project agent loads and its frontmatter hooks don't run:

```json
{
  "strictPluginOnlyCustomization": ["hooks"]
}
```